**What is the "SCM connector" in Claude Code self-hosted environments actually for? Our GitHub Enterprise Server is only reachable on our internal network, so it sounds relevant.**

It was designed for a setup like yours, but it isn't available, so you can't use it. The design is a standing WebSocket connection from the orchestrator, the process that starts runners as sessions queue, to Anthropic's control plane. Over that connection, hosted flows that run before a session starts, such as the repository picker and the branch or ref resolver, would reach a GitHub Enterprise Server host that's routable only from inside your network.

Leave the orchestrator's `--scm-connector-*` flags unset. Self-hosted environments are a public beta for Team and Enterprise plans.